**Decision guide: which switch controls dynamic workflows in Claude Code**

Dynamic workflows are the multi-agent workflows that Claude writes in Claude Code. Three controls affect whether they are available, and the choice depends on who should be affected and for how long.

| Goal | Control |
| :- | :- |
| Change it for yourself, in either direction | `enableWorkflows` setting |
| Turn it off for everyone the settings reach | `disableWorkflows` setting |
| Turn it off for a single session | `CLAUDE_CODE_DISABLE_WORKFLOWS` environment variable |

**Only you.** `enableWorkflows` is a Boolean accepted in any settings file. With the key unset, which is the default, your plan decides: the Pro plan has workflows off and other plans have them on. Write `true` or `false` when that default doesn't suit you.

```json
{
  "enableWorkflows": true
}
```

**Everyone.** `disableWorkflows` is also a Boolean accepted in any settings file, with a default of `false`. At `true` it removes dynamic workflows along with the bundled workflow commands, which suits an organization acting through managed settings.

```json
{
  "disableWorkflows": true
}
```

A value of `false` does not force workflows on. It behaves as if the key were absent and leaves the outcome to `enableWorkflows` and the plan's default.

**One session.** Set `CLAUDE_CODE_DISABLE_WORKFLOWS` for the session in question. While it is set, `enableWorkflows: true` has no power to restore workflows. The variable and `disableWorkflows` can't reverse each other either: once one of the two has turned workflows off, the other can't turn them back on.